**Styling a string in a Claude Code mod**

Red letters, a blue background, or a struck-through word in a Claude Code mod's interface all come from props on one element. For the letters' color, set `color`, as in `'red'`. For the background, set `backgroundColor`, as in `'blue'`. The on-off styles, each set to `true`, are `inverse`, `dimColor`, `strikethrough`, `underline`, `italic` and `bold`. The element that accepts them is `Text`, and the string itself goes in its `children` array, as in this JavaScript:

```javascript
Text({ strikethrough: true, children: ['strikethrough'] })
```